The description of what a clinical trial is testing for safety and effectiveness, and of any control product, is written under subheadings and never directly beneath the two parent headings. Both of those headings carry the instruction "No text is to be entered in this section; rather it should be included under the relevant subheadings below." They are Section 6, "Study Intervention," and Section 6.1, "Study Intervention(s) Administration," in the NIH/FDA protocol template supplied with Anthropic's Clinical Trial Protocol skill.